**Why a served-version change is rejected for its body**

A `400` on a request to switch the version members receive can come from the body's shape. The Claude Enterprise Plugins API accepts exactly `{"served_version_id": "pluginver_..."}` there. The shortcut `latest`, an ID without the `pluginver_` prefix, a `null`, a missing field and an extra field are all refused, since nothing else on the plugin can be updated this way. In the Python SDK, the valid request passes the plugin ID and that one keyword to `update`:

```python
import anthropic

client = anthropic.Anthropic()

plugin = client.organization.plugins.update(
    "plugin_01Hq3vX8kZcN2mB7pR4tY9wL",
    served_version_id="pluginver_01Km7tL4pR9xF5sU2zV3jP6q",
)
print(plugin.id)
```